Hikers refine a multi-day trek over several turns in a trail-planning chat. The developer looks at Claude's `thinking` blocks, sees only a few short status lines, and draws two conclusions: the blocks can be rewritten before the next turn, and such little text must be cheap.

Neither holds. The lines are thinking titles, a Messages API beta enabled on streamed requests with `thinking.display` set to `"titles"` and the `thinking-display-titles-2026-12-01` header. A block that holds titles works like any other `thinking` block. It goes back to the API unchanged, under the usual rules for sending thinking blocks back, so the app should store it exactly as received.

The short display also doesn't shrink the bill. A request that shows titles is charged for the full thinking tokens, whatever length the visible lines have.